A library-lending app has its identity provider registered and a federation rule with the `workspace:manage_tunnels` scope ready. The developer now wants Claude agents to reach a private catalog MCP server from a Console workspace named "branches," which is not the organization's default. She asks whether the rule alone is enough.

For MCP tunnels on Claude Platform (research preview) with programmatic access, it is not. The Tunnels API authorizes against the workspace memberships of the rule's service account. A tunnel in a non-default workspace therefore needs two more steps.

First, add the rule's service account to that workspace. Second, pass the workspace ID when deploying the tunnel stack. The setting depends on the deploy tool:

| Deploy tool | Setting |
| --- | --- |
| Helm | `api.wif.workspaceId` |
| Docker Compose | `ANTHROPIC_WORKSPACE_ID` |